A platform engineer at a logistics company has just inherited a deployment on the Upbound Platform and would like Claude to help with the daily work on it. She wonders whether anything ready-made exists for that platform, or whether she would have to start from nothing.

The Claude marketplace lists a plugin called Upbound that fits her case. It supplies skills for working with the Upbound Platform, and its listing names five areas that those skills cover: control planes, spaces, realms, packages, and fleet-wide resource queries. The listing is at https://claude.com/marketplace/plugins/upbound, where an "Add to Claude" link opens in a new tab. Under "What's included", the page shows one skill, upbound-hub, so she can check what the Upbound plugin contains before she adds it.